**Our agent keeps citing a low-quality site in a session that has hours of context I'd hate to lose. Any way to cut that site off now?**

Yes. In Claude Managed Agents (beta, header `managed-agents-2026-04-01`), the domain lists on `web_search` and `web_fetch` can change after the session is created. Wait until the session is idle, then update the session's tools with the new list, for example by adding the site to `blocked_domains` or dropping it from `allowed_domains`. An entry can carry only one of those two lists, and each tool has its own, so change both tools if both should avoid the site. The new lists apply for the rest of the session. In a multiagent session, each thread starts using them on its next turn.